A second deployment doesn't call for a second tunnel in Claude Enterprise. To run another install of an MCP tunnel that already exists, the Owner skips **Create tunnel**, goes to the existing tunnel's page, and creates a connect token named for the new install. If all you want is one extra host alongside a running Docker Compose install, leave the full setup aside and copy the first host's files by following the add-a-host procedure.